**Q: I heard Claude Tag gives Claude one shared identity in Slack. Does that mean my DMs with Claude now go through the team's identity, and do I have to link my account again?**

Neither. One-to-one direct messages with Claude in Slack still run on your own claude.ai account after the switch to Claude Tag, the same way they did under the earlier Claude in Slack app. The shift to a shared identity, a single agent identity for the whole team, applies to channels.

If you already linked your claude.ai account, you keep that connection. It still matters, because the linked account is what powers your DMs with Claude.